**Tracing one portrait scan through Claude's resize calculation**

Claude charges `ceil(width / 28) * ceil(height / 28)` visual tokens for an image. When an image exceeds the model's edge cap or token cap, the Claude API reduces it to the biggest aspect-preserving size satisfying both. This Python function predicts the result before padding:

```python
import math

def resized_size(width, height, max_edge, max_tokens):
    def fits(w, h):
        return (math.ceil(w / 28) * 28 <= max_edge and math.ceil(h / 28) * 28 <= max_edge
                and math.ceil(w / 28) * math.ceil(h / 28) <= max_tokens)
    if fits(width, height):
        return width, height
    if height > width:
        h, w = resized_size(height, width, max_edge, max_tokens)
        return w, h
    aspect = width / height
    lo, hi = 1, width  # lo always fits; hi never fits
    while lo + 1 < hi:
        mid = (lo + hi) // 2
        if fits(mid, max(round(mid / aspect), 1)):
            lo = mid
        else:
            hi = mid
    return lo, max(round(lo / aspect), 1)
```

Call `resized_size(1075, 1520, 1568, 1568)`, using the standard-tier limits for models other than Claude 4.7 and later.

1. `fits` rounds each side up to a multiple of 28, giving 1092 and 1540. Both pass the edge test, yet 39 × 55 = 2145 tokens fails the token test. Short sides alone do not prevent a resize.
2. The scan is taller than wide, so the function swaps the sides and solves 1520x1075.
3. The binary search tries widths, pairing each with height `max(round(mid / aspect), 1)`. Width 1307 pairs with 924 and costs 47 × 33 = 1551, which fits. Width 1308 pairs with 925 and costs 47 × 34 = 1598, which does not.
4. Swapping back returns 924x1307.

The `round()` calls send exact halves to the even neighbor, matching the API. A port to another language must keep that behavior.